**Q: Our pen tester flagged that the self-hosted Claude Managed Agents console loads with no login prompt. Did we misconfigure something?**

No, that is how it is designed to work. The console is a webpage that the server serves on the same address and port as API requests (`127.0.0.1:8400` unless you change `server.addr`), and it is on by default. Loading the page requires no credential, so anyone who can reach that address can see it. Doing anything in the console is different: a person must first sign in through your identity provider.

Because the console has no port of its own, its exposure matches the API's exposure. If you don't want the page served at all, you can turn the console off.